`/add-commerce-flow` and `/review-commerce-agent` both operate on an agent that already exists, but they do different work. The first extends the agent by one flow. The second maps the agent, compares it with the reference implementation, and converts the parts you pick. They are two of the four commands in the Claude Code plugin bundled with Claude for commerce, an open-source blueprint for shopping and merchant agents on Claude.